A brand designer at a hotel group wants the pictures shown behind Zoom Rooms screens tidied up. She asks a developer to list what is stored, see the defaults, sort images into folders and delete outdated ones.

The Zoom Rooms Content API manages the background image library under `/rooms/content/background`. The Zoom plugin for Claude (`anthropics/knowledge-work-plugins`) lists these paths in its Rooms reference, relative to `https://api.zoom.us/v2`:

```
GET                /rooms/content/background/contents
GET, DELETE        /rooms/content/background/contents/{contentId}
GET                /rooms/content/background/defaults
GET, POST          /rooms/content/background/folders
GET, PATCH, DELETE /rooms/content/background/folders/{folderId}
```

`GET /contents` lists the library's contents, and a single item is read or deleted by its `{contentId}`. `GET /defaults` lists the default contents. Folders are listed with `GET`, added with `POST`, then read, updated or deleted by `{folderId}`. The developer checks each operation's scopes on the Zoom API Hub first.